A first draft of a phase 2 or 3 clinical trial protocol, for either a drug or a medical device, can be produced in Claude Code from NIH/FDA guidelines and comparable trials. Such a draft stays preliminary and carries no official determination or approval from the FDA or an IRB. The tool that writes it is the Clinical Trial Protocol skill, found at `skills/clinical-trial-protocol` in the Claude for Healthcare plugin of the anthropics/healthcare repository on GitHub.